Better cache hit rate was the goal of a Claude API optimization on January 10, 2025, which targeted prompt caching (caching and reusing prompt content) in asynchronous batch processing. A few weeks before, on December 19, 2024, the same batch feature had received support for a delete endpoint. Both changes belonged to the Message Batches API.